A department chair gathers supplies for a shared lesson and ends up with rulers that nobody uses, while the extension activity calls for an article that appears on no list. She wants a supply list that she can trust when preparing for several classrooms.

In the `k12-lesson-plan-creation` skill, which comes with Claude for Teachers and lives in anthropics/k12-teacher-skills on GitHub, the Materials list and the lesson must match both ways. Each listed item is used somewhere in the lesson, so unused rulers would not be listed. Every item that the lesson sends students to, in phases and extensions alike, appears in Materials. Anything students read is either printed in the package or named by its exact title, so the extension article would be included or identified precisely. These are hard requirements in the skill's output contract.